Three internal tool servers exist at a print-on-demand poster shop, all written as MCP servers during a hackathon. Two use a transport other than Streamable HTTP, and one answers any caller with no sign-in. The developer wants designers to use all three from claude.ai.

An MCP tunnel in Claude Enterprise connects claude.ai to such servers, but each server must meet three conditions. It must use the Streamable HTTP transport, it must require OAuth, and it must fit the limits for MCP servers.

So two servers need moving to Streamable HTTP, and the open one needs OAuth before it gets a route. The sign-in matters because the tunnel stack's proxy doesn't authenticate its caller: any process that can reach the proxy can reach the MCP servers behind it.